Requests to a Claude Platform workspace can go on succeeding for as long as an hour after an encryption key problem begins and only then start to fail. Two events produce that pattern in a workspace encrypted with a key you hold yourself. One is an unreachable key management service. The other is someone revoking or disabling the key, provided that it had already taken effect. The feature involved is the customer-managed key (CMEK), available through Enterprise Frontier Safeguards, which is in beta, or through Enterprise Data Controls.